When a print shop's proofing service hits any rejected request, it retries without its uploaded layout instructions. That hides unrelated mistakes in the request, which ought to surface.

The layout instructions are a custom Agent Skill, and the Anthropic Python SDK pattern separates Skill errors from other bad requests. It catches `anthropic.BadRequestError`, checks whether the error text contains `"skill"`, and re-raises everything else:

```python
client = anthropic.Anthropic()

try:
    response = client.messages.create(
        model="claude-opus-5-6",
        max_tokens=4096,
        container={
            "skills": [
                {
                    "type": "custom",
                    "skill_id": "skill_01AbCdEfGhIjKlMnOpQrStUv",
                    "version": "latest",
                }
            ]
        },
        messages=[{"role": "user", "content": "Proof this flyer"}],
        tools=[{"type": "code_execution_20250825", "name": "code_execution"}],
    )
except anthropic.BadRequestError as e:
    if "skill" in str(e):
        print(f"Skill error: {e}")
    else:
        raise
```

The shop's fallback logic belongs in the `if` branch, so it runs only for Skill-related failures.